An administrator at a media company added a hook in the claude.ai admin console on Monday morning. By the afternoon, well past the hourly poll, one developer's Claude Code session still wasn't using it. The developer mentioned a prompt he had left unanswered.

That prompt is the explanation. Server-managed settings are the policy Claude Code fetches from the admin console or a self-hosted Claude apps gateway, and certain changes to them need approval. A hook and an `env` variable are examples. When Claude Code asks for approval, the change waits until the developer gives it. The administrator should tell developers to expect the security approval dialog and to respond to it. She shouldn't assume everyone sees one, though, because some kinds of sessions apply the change without asking.